Three things feed the `anthropic-beta` header when the Anthropic Terraform provider reads a tunnel's CA certificate. The first is `mcp-tunnels-2026-06-22`, which goes out on every request whether or not you configure anything. The second is the `betas` set on the provider itself. For any further header values, there is an optional List of String argument, also named `betas`, on the `anthropic_beta_tunnel_certificate` data source.